**Is there a way to get my blood test results into Claude and see whether my numbers have been changing?**

Yes. Bloodwork is a plugin in the Claude marketplace that brings your blood test results into Claude. Its listing describes three things that it shows. The first is every value in your results, compared against the range that your own lab uses. The second is how each of those values moved over time, which covers the changes you're asking about. The third is the reference for any marker, where a marker is one of the things a blood test measures. You can get the plugin from its marketplace page, which has an "Add to Claude" button.